Sorting customer comments by tone calls for a label from a fixed set, and a `String` field does not state that set. With structured outputs, where Claude's response conforms to a JSON schema, a Claude Ruby SDK model can list the permitted values as symbols in the field's type:

```ruby
class Comment < Anthropic::BaseModel
  required :tone, Anthropic::EnumOf[:positive, :neutral, :negative]
end
```

The result is an enum field, meaning one whose value is constrained to the listed choices. The type that builds it is `Anthropic::EnumOf`.